A software company offers Claude to business clients in several forms, including a chat workspace and a developer endpoint. Some clients get zero data retention (ZDR), and others get Enterprise Frontier Safeguards. An engineer asked to estimate how many customer records to register with Anthropic starts by simply counting clients.

Another step comes before the count. The records are Claude Platform user profiles, which let Anthropic tell one end customer's requests apart from others'. A platform that offers end customers Enterprise Frontier Safeguards, or offers them ZDR on certain models, first classifies each offering. That classification sets how many user profiles the platform needs.

The engineer therefore lists the company's offerings and classifies each one, asking the Anthropic account team about any part of the product that is unclear. After that, the team creates the profiles with `POST /v1/user_profiles` and sends their IDs on the matching requests.